**`repository_limit_exceeded` from the 32 and 5,000 limits**

`repository_limit_exceeded` (status `400`) also covers three Bundle-wide caps in the Claude Tag API beta for Claude Enterprise organizations. They apply only to repository updates that add an entry.

| Limit | Value |
| --- | --- |
| GitHub organizations and personal accounts with access | 32 |
| Individually named write-access repositories in one of them | 5,000 |
| Read-only repositories in one of them | 5,000 |

Each count includes access that repository reads don't show, such as a personal account's repositories or a disconnected GitHub organization.